A remote MCP server that uses elicitation, the specification 2026-07-28 feature for asking the person for input during a tool call, has no way to know which time limit a given Claude chat conversation enforces. The limit may be per answer, on the whole tool call from its start, or both. Two practices cover every case: send elicitation requests early in the call, and accept an answer and its `requestState` for at least four minutes after sending a request.